Claude Fable 5.1 is able to carry out very long tasks with little direction about method, and it does this best when the goal is clearly stated. One area still calls for prompting. On complex asynchronous workloads, meaning jobs that proceed without a person replying at each step, the model can end its turn while work remains. Anthropic's advice for those workloads is to add a nudge to the prompt that tells Claude Fable 5.1 to keep going until the work is done.